Targeted marketing for Anthropic's websites, which is not needed to deliver the Services, includes Microsoft and Twitter cookies. On claude.ai and claude.com, Microsoft's 1-day cookie is `_uetsid`, its 90-day cookie is `_uetmsclkid` and its 390-day cookie is `_uetvid`; the 390-day cookie on bing.com is `MUID`. From Twitter, the two 400-day cookies on t.co are `muc` and `muc_ads`. The four 348-day cookies on twitter.com are `guest_id`, `guest_id_ads`, `guest_id_marketing` and `personalization_id`.